`data/connect-token` is the file in the deployment directory where a Docker Compose install of a Claude Enterprise MCP tunnel stores its connect token. Writing a new token replaces the old one, so first confirm your secrets manager has the old token and keep it there until it's revoked.

```bash
(
  sudo -v && printf 'Connect token: ' && read -rs TOKEN; echo
  [ -n "$TOKEN" ] && printf %s "$TOKEN" |
    sudo install -m 0400 -o 65532 -g 65532 /dev/stdin data/connect-token &&
    sudo ls -l data/connect-token
)
```

The listing should show the current time and a size above zero.